The slash command `/claude-api` calls the `claude-api` skill directly in Claude Code, where this Agent Skill for Claude API development is bundled.

```text
/claude-api
```

Typing it is optional in two situations, because the skill activates automatically: when the project already imports an Anthropic SDK, and when you ask Claude for help building something with the Claude API.